By the fourth or fifth step of a long plan with interdependent parts, every frontier model except Claude began to take shortcuts or lose track of constraints in one financial startup's benchmarks. Straightforward queries showed no such gap, since performance there was comparable. Other models "would start strong and then quietly drop a constraint by step five," according to Vinoo Ganesh, speaking about his company's own workloads. Ganesh is CEO of Kepler, which ran the tests. Anthropic's April 2026 profile gives no model versions for the benchmark itself but lists Opus 4.7 and Sonnet 4.6 as the Claude models in Kepler's pipeline.